When Web Fetch fails in a Code session of Claude Desktop on third-party (3P) on a network with no route to `api.anthropic.com`, the failure comes from its domain check. Web Fetch looks up every domain in Anthropic's blocklist and can't proceed when that host is unreachable. To have pages fetched with the blocklist check omitted, give the `skipWebFetchPreflight` setting the value `true`.